The question "What is quantum computing?" can be pictured as five pieces: "What", "is", "quantum", "computing", and "?". Such pieces are not always whole words; they may also be parts of words, spaces, or symbols. They are called tokens, and a Claude model such as "claude-haiku-4-5" produces them from the input text in tokenization, its first processing stage after a request arrives through the Anthropic API.